A commercial counsel at a software company has been told that some updates to her team's standard contract positions are waiting for a decision. She wants to look at each suggestion herself and have only the ones she agrees with become part of the team's rules.

The `review-proposals` skill in the Commercial Counsel plugin (`commercial-legal`), part of Anthropic's GitHub repository anthropics/claude-for-legal, covers this job. Pending playbook update proposals come from the plugin's playbook-monitor agent. The skill lets an attorney review them and approve or reject them, and it applies the approved changes to the team's practice profile. That profile is first written by a cold-start interview, through which the plugin learns the team's own playbook and not a generic one. She starts the review with:

```
/commercial-legal:review-proposals
```